A volunteer at a community center helps newcomers who would rather speak to Claude in their own language than in English, and needs to know who is covered. Claude's voice mode, for spoken conversations, supports the following languages on all plans, on Claude Mobile, Claude Desktop, and the web: Amharic, Arabic, Belarusian, Bosnian, Bulgarian, Cantonese, Catalan, Chinese (Mandarin), Croatian, Czech, Danish, Dutch, Egyptian Arabic, English, Estonian, Finnish, French, German, Greek, Hebrew, Hindi, Hungarian, Indonesian, Italian, Japanese, Kannada, Korean, Latvian, Macedonian, Malay, Marathi, Norwegian, Persian, Polish, Portuguese, Romanian, Russian, Serbian, Slovak, Slovenian, Spanish, Swahili, Swedish, Tagalog, Tamil, Telugu, Thai, Turkish, Ukrainian, and Urdu. A visitor on the Free plan who speaks Swahili or Tamil can therefore use it. The volunteer should note that every language other than English is in beta.